The condense_part prompt in Anthropic's Clinical Trial Forecast skill ends its ordered cutting procedure with a fallback, step 6. It applies only if the report part is still over its word ceiling after the earlier steps. Claude then shortens the remaining subsections in proportion to their load, which is based on the supplied ranking of where the forecast's uncertainty sits. The headline table is never shortened.